Aiko wants the people who install her Claude Code mod to adjust a few values without editing her code, and so far she has hard-coded them. A mod gets such values through its hooks module, the entry point of the plugin directory. That module is an ES module that exports `register(on, options)`:

```js
export function register(on, options) {
  // options holds the userConfig values
}
```

Aiko declares the adjustable values as `userConfig` fields in the plugin manifest, `.claude-plugin/plugin.json`. The `options` argument then holds the values of those fields, with defaults already filled in, so she reads them there instead of from constants.

She prefers TypeScript, which works too: the module can be named with `.js`, `.mjs`, `.cjs`, `.jsx`, `.ts`, `.mts`, `.cts`, or `.tsx`.